**Rotation is the only option on the tunnel's token**

Rotating may be all that a Claude Enterprise organization can do with the token on a compromised tunnel's page. In that case, responders follow the **Beta token** steps. When the value can be displayed instead, they follow the steps written for "This is a beta tunnel." This test is for organizations without access to MCP tunnels, whose tunnel pages carry neither a banner nor a **Beta token** but a **Tunnel token**.